An employment attorney who usually appears in federal court has a case in a state court before a judge he has never met, and he worries that his usual habits may not fit there. The deposition-prep skill in Anthropic's claude-for-legal litigation-legal plugin tells Claude to research the applicable deposition rules for both the forum and the witness type. The rules it names are FRCP 30 or the state equivalent, local rules, and the judge's standing orders on depositions. Claude is to cite primary sources for what it finds. The skill warns against applying a one-size prep structure, since question form, the handling of documents and the use of impeachment material all depend on witness posture. In this case the research would cover the state's rule, local rules and that judge's orders.